**Newest web search version, but plain direct searches. Possible?**

*I want `web_search_20260318` on the Claude Messages API without searches going through code.*

Set `allowed_callers`, the field that controls whether Claude calls web search directly or from code execution:

```json
{"type": "web_search_20260318", "name": "web_search", "allowed_callers": ["direct"]}
```

You have to set it explicitly. On `web_search_20260209` and later, `allowed_callers` defaults to `["code_execution_20260120"]` instead of `["direct"]`. That default runs web search from inside code execution for dynamic filtering, where Claude writes code that filters results before they reach the context window.

Every version of the tool accepts the field. Models that don't support programmatic tool calling require `["direct"]`; without it, the API returns a 400 error telling you to set it.